A founder named Tobias has an investor meeting coming up and needs three things about the pet insurance market: slides to present, a spreadsheet that shows the math, and a list of where each number came from. He has never built such an estimate and is unsure which method to follow.

In Claude Cowork, a workspace in Claude, Tobias has two jobs: describe the market he is sizing and specify the outputs he wants. He can ask for a PowerPoint presentation, an Excel workbook with detailed methodology, and a Markdown source document with citations. The methodology is left to Claude, which researches and calculates. When the work is done, Claude saves the finished files to his computer. For a task started from the Claude Desktop app, that saving happens through the app while it is open.